While a long data export runs, an analyst wants his Claude Code extension to show one status line that updates in place and disappears when the job ends. He also wants to open a small panel, let a colleague pick an option, and get that choice back.

Claude Code 2.1.333 covers both needs for mods, the extensions that work through Claude Code's `$` calls. `$.ui.toast` gained three options, `place`, `key` and `priority`, which let a mod keep, replace and remove one line on the notification bar.

For the panel, `$.ui.open` gained `wait`. With it, the call resolves when the pane closes, and the result is the `value` that was passed to `$.ui.close`. The analyst's mod opens the pane with `wait`, closes it with the chosen option as `value`, and continues from that answer.